**Keeping only the agents that run a given model**

A shell script wants the full record of each agent (a beta Claude API resource) that mentions `claude-opus-5-6`. `grep` works on lines, so each record has to fit on exactly one line. The `ant` CLI handles pagination of list endpoints by itself, and the output format that writes one JSON object per line is `jsonl`:

```bash
ant beta:agents list --format jsonl | grep claude-opus-5-6
```

Every matching line is an entire agent object, ready for the next step of the script.